Self-nomination is one of two ways to advance on the Model Context Protocol (MCP) contributor ladder defined by SEP-2148, created on 2026-01-15. Contributors put themselves forward when they believe they meet a role's requirements; the alternative is nomination by a sponsor who has observed their work. The paths are equally valid, though self-nomination is encouraged and preferred because it shows initiative and awareness of one's own contribution scope. It does not remove the sponsorship requirement: the nominee still needs the required sponsors, who confirm their support in the nomination issue.